**I'm new to the Claude API. What does a minimal document summarizer look like in Python?**

Here is `basic_summarize` from the Claude Cookbook summarization guide. `client` is an `anthropic.Anthropic` instance, and `get_text` is a helper that joins the response's text blocks.

```python
def basic_summarize(text, max_tokens=8192):
    prompt = f"""Summarize the following text in bullet points. Focus on the main ideas and key details:
{text}
Wrap your entire summary in <summary></summary> tags.
"""
    response = client.messages.create(
        model="claude-sonnet-5-5",
        max_tokens=max_tokens,
        system="You are a legal analyst known for highly accurate and detailed summaries of legal documents.",
        messages=[{"role": "user", "content": prompt}],
        stop_sequences=["</summary>"],
    )
    return get_text(response).split("<summary>", 1)[-1].strip()
```

The prompt has three parts: the instruction, the document and the tag request. Treat it as a starting point, since its output has no standard format.